**Building a cost estimate for EFS with our own bucket. What line items belong in it?**

Put zero for Anthropic and the rest under your cloud provider. Anthropic doesn't charge for customer-owned storage, the Enterprise Frontier Safeguards (EFS, in beta) feature that keeps data in a bucket in your cloud account. Your provider does bill you, for these items:

- storage
- reads
- writes
- key operations
- network transfer, where any applies

Key operations deserve their own line, since you create the encryption key for the bucket in your account and your provider charges for operations on it.